**Q: If a page request to the Claude for Government audit feed times out and I retry, won't I end up with doubled records in Sentinel?**

Not if your collector deduplicates on the event `id`. In the Claude for Government Compliance API, each event's `id` (for example `activity_01js0example000000000000`) is stable and unique, so the same event carries the same value every time you fetch it. Once the collector skips IDs that it has already forwarded, you can retry a page or send a `since` start time that overlaps the previous run, and Microsoft Sentinel or any other SIEM won't receive duplicate records. The deduplication is your collector's job, so build it in before relying on retries.